**Should the domain list for searching be identical to the one for fetching pages in a Managed Agents agent?**

They are separate lists chosen on different grounds. In Claude Managed Agents (beta), `allowed_domains` is set per web tool, and the recommendation is an allowlist on both.

For `web_fetch`, include only the sites the agent needs. A support agent that reads your help center would list the help center and nothing more. For `web_search`, include the sites you want results to come from.

The field name depends on the SDK: Java and PHP use `allowedDomains`, while C# and Go use `AllowedDomains`. With a self-hosted sandbox these lists still matter, because the web tools run on Anthropic's servers and your firewall does not limit them.